**Q: Where does Claude Desktop on third-party (3P) put my own skills? And when I edit one, is the previous text overwritten?**

Skills that you created or uploaded are in `local-agent-mode-sessions/skills-plugin/`, inside the application-data directory. That directory is `~/Library/Application Support/Claude-3p/` on macOS, `~/.config/Claude-3p/` on Linux, and normally `%LOCALAPPDATA%\Claude-3p\` on Windows.

Whether earlier text survives depends on your version. In Claude Desktop 20.10192.0 or later, the folder also holds up to 20 earlier versions of each skill. Those versions can include content that you have since removed, so a paragraph you deleted from the current skill can still be on disk in one of them.